An empty string is what a water utility's leak-analysis agent sends back whenever a pause ends with nothing new. Claude learns nothing about whether the pipe-network analysis is still going.

For async tools on the Claude API, which need a supporting model, Anthropic recommends wording that tells Claude how a wait ended. The answer to a `wait` call is an ordinary `tool_result`. When its message has no late result (a later result for a slow call), the `content` depends on what remains:

* A call is left running: `No news. The wait ended after {seconds} seconds.`
* No call is left running: `No call is running.`

`{seconds}` is the number of whole seconds that the application held the call unanswered. After a 90-second hold, the agent sends `No news. The wait ended after 90 seconds.` If it answered without holding, the number is `0`. The API doesn't check these strings.